The Admin API on Claude Platform is available to two kinds of organization: Claude Console organizations and Claude Enterprise organizations. Organizations on the claude.ai Team plan cannot use it. An individual Claude Console account cannot create an Admin API key either. Such an account must first set up an organization on the Organization settings page of the Claude Console, at `platform.claude.com/settings/organization`.